# Troubleshooting: the thread is still `running` after the turn stopped

**Applies to:** Claude Managed Agents sessions with async tools (beta header `managed-agents-2026-04-01`), in which the agent starts scripts that call its tools.

**Symptom:** The turn hit a stop, such as the tool use limit, but no idle event arrived.

**Cause 1: scripts are still working.** Most stops leave scripts open with no time limit. The thread stays `running` and runtime accrues. If no message comes, it goes idle once every script has ended or needs an answer, except when the error came as the thread started to run again. The idle event carries the stop's own reason, such as `retries_exhausted` or `budget_reached`, when no script is open, and `requires_action` when a call waits on you.

**Cause 2: scripts are paused.** After a stop other than the budget, the server can pause scripts because the agent has a lot of unread output. Unless a call waits on you, the primary thread stays `running` until you send a message or an interrupt. After a few hours with neither, a `session.error` event arrives and the thread goes idle with `retries_exhausted`. The server ends paused scripts instead on a subagent's thread. It also ends them on the primary thread after an `exhausted` error (a `session.error` whose `retry_status` type is `exhausted`) from outside a model request.

**Fix:** Interrupt the agent to end the scripts. At the budget, the server ends some on its own. A message ends scripts in narrower cases: on the primary thread after that outside-a-model-request error, where new calls can otherwise still run, and on a subagent's thread after any non-budget stop. The message must precede the idle event, and scripts waiting only on you survive it. On the primary thread, an error raised as the thread starts to run again is excluded.